**Do most people tell Claude how to behave with them, or just ask their question?**

Most don't say. Anthropic's AI Fluency Index (February 2026) found that users told Claude how they'd like it to interact with them in only 30% of the conversations studied, a sample of 9,830 multi-turn Claude.ai chats from one week in January 2026. The report lists this habit, which it calls setting the terms of the collaboration, among the areas where many users could improve. Its advice is to state your expectations explicitly at the start, for example "Tell me what you're uncertain about," because doing so can change the dynamic of the rest of the conversation.